**Q: Can I run the tests for the merchant Agent SDK package in CI without a key, and what do they check?**

No credentials are needed. In Anthropic's commerce-agents repository, run:

```bash
pytest merchant-agent/runtime-agent-sdk/tests
```

The suite for `merchant_agent_sdk` calls the registered tools in-process with a scripted client. It also makes two comparisons against the core merchant agent: the registered tool surface is checked against `merchant_agent.tools.registry`, and the analysis subagent's tools are checked against `ANALYSIS_READ_TOOLS`. According to the package's README, those comparisons mean the package cannot drift behind the core.